**Q: A colleague told me I should always put the repository name and pull request number into the prompt when Claude Code Action reviews a PR. Is that real advice?**

Yes. The Claude Code Action solutions guide lists it among the key configuration points for automatic pull request review: "Always include `REPO` and `PR NUMBER` for context". The examples place both lines at the start of the `prompt` input and fill them with GitHub Actions expressions:

```yaml
prompt: |
  REPO: ${{ github.repository }}
  PR NUMBER: ${{ github.event.pull_request.number }}
```

The review instructions follow after those two lines. The basic review, the review with progress tracking and the review limited to specific file paths all open their prompts this way.